**Grading RAG answers with a Claude judge**

Retrieval augmented generation (RAG) lets Claude answer domain-specific questions from a knowledge base. The Claude Cookbook RAG guide, published July 2, 2024, measured such a system end to end by using one model to grade another. In the recorded run, Claude 3 Haiku generated the answers and Claude 3.5 Sonnet acted as the judge, so absolute scores will differ on current models.

For each question, the judge compared a Generated Answer with a reference called the Correct Answer. Its verdict came back inside `<content>` tags, with the reasoning first and the ruling second:

```xml
<content>
<explanation>...</explanation>
<is_correct>true</is_correct>
</content>
```

A failing answer carried `<is_correct>false</is_correct>` instead.

Claude 3.5 Sonnet graded substance rather than wording. An answer could be phrased differently from the reference, or go into more detail, and still pass. Two conditions applied: it could not contradict the Correct Answer, and it could not leave out critical information.

The line between a harmless omission and a real error showed in two questions about dates. An answer that gave a single release date for two separate releases failed as a critical factual error. Another answer dropped the specific months of two launches but kept their order, and it passed.

One of the guide's own reference answers supports grading this way. It held that an eval set, meaning the collection of test cases used to measure a system, is better built from a larger number of automatically graded cases than from fewer cases with high-quality human grading. The recorded end-to-end run graded 100 questions with the model judge.